**Step 0.5 spot-checks and the places they cover**

Step 0.5 spot-checks come from a prerequisite step of `/claude-api hillclimb`, the claude-api skill's loop for tuning a Claude app against an eval, and they are applied again to each round's new row. The status table is always checked. The Summary tab is checked too when the full viewer, `build-report.mjs`, built the report. Each metric and perf column has to exist, hold a plausible value and agree with the round's change. If a column stayed still when the change predicted movement, the eval runner has a bug.